Claude Models on Google Cloud (Anthropic managed) offers few of the Admin API's organization-management endpoints, and an Admin API key (`sk-ant-admin...`) doesn't work on it. The Claude Console takes over two jobs on this platform. Workspaces are managed there, and customer-managed encryption keys (CMEK) are registered, verified and attached there too.